An operations director has decided to try Anthropic's plant-work plugin and wants the first steps. His developer colleague has already cloned the files and would rather run that copy.

Claude for Manufacturing can be started either way. The director installs it from the Claude plugin directory and then says "set us up". The developer runs it from the local checkout with this command:

```
claude --plugin-dir .
```

She then says the same phrase, "set us up".

Both routes lead to the plugin's `onboarding` skill. It asks which ERP, CAD, maintenance and document systems the plant uses, learns the plant's exports, shift pattern and vocabulary, and hands back a list of anything still missing. After setup, each of them describes what is needed, and the matching skill picks up the request.